Staff at a physical therapy group keep asking their Owner to let Claude read their Google Drive folders and calendars. He figures that anything he enables himself falls under the Business Associate Agreement (BAA), since the Claude Enterprise organization has the HIPAA configuration applied to local Claude Code and Cowork sessions.

That assumption is wrong. The BAA doesn't cover connectors (Google Drive, Gmail, Google Calendar, and custom connectors), the built-in GitHub integration, desktop extensions, or Claude in Chrome, even after an Owner turns them on. All of them start off. An Owner turns on each connector, and the GitHub integration, in **Organization settings > Connectors**. Each desktop extension has to be added to the **Desktop extension allowlist** on that same page. Claude in Chrome is enabled in **Organization settings > Claude in Chrome**. Whatever he enables, staff must keep protected health information out of it.